Marisol runs a small bakery and wants a dancing croissant for her staff's Slack channel, but she has no words for the kind of movement she pictures. Anthropic's slack-gif-creator skill, kept in the anthropics/skills GitHub repository, gives a vocabulary for this. A skill is a folder of instructions, scripts and resources that Claude loads for specialized tasks, and this one covers animated GIFs for Slack.

It describes eight animation concepts: shake/vibrate, pulse/heartbeat, bounce, spin/rotate, fade in/out, slide, zoom, and explode/particle burst. Each comes with notes on building it with Python and PIL, the imaging library the skill draws with.

Marisol does not have to pick only one. The skill encourages combining concepts and names two pairings as examples: bouncing with rotating, and pulsing with sliding. Her croissant could drop in with a bounce while it turns.